**Having Claude recommend a connector in a conversation**

A developer who wants Claude to bring up their MCP server in-chat, at a point where it fits what the user is working on, needs the server listed in Anthropic's directory. Nothing further has to be switched on, because each directory listing qualifies automatically without an opt-in step. A server distributed only as a custom connector, added by entering its URL, will not be recommended at all. The name of this recommendation feature is Suggested Connectors.